**Onboarding conversation: which API gets effort on which cloud?**

A new engineer, Priya, asked her mentor Tomas why the team's effort settings looked different between deployments.

**Priya:** Effort just controls how many tokens Claude spends. Why does the API matter?

**Tomas:** Two products expose it. The Messages API reads `output_config.effort` on the request, and Managed Agents reads `effort` on the agent's model object or a session's model override. Every cloud platform lists the first. Four don't list the second: Amazon Bedrock (bedrock-runtime), Claude Models on Google Cloud (Google managed), and Microsoft Foundry under both its Anthropic and Azure hosting.

**Priya:** So Google Cloud is split?

**Tomas:** Yes. The Anthropic managed offering covers Managed Agents, with exactly the models on its Messages API list. The Google managed one is Messages API only.

**Priya:** And bedrock-runtime has no Managed Agents entry, but Amazon Bedrock does?

**Tomas:** Right, and there is a neat match. The 17 models with Managed Agents effort on Amazon Bedrock are the same 17 with Messages API effort on bedrock-runtime: Claude Haiku 5.5; Claude Sonnet 4.6, 5, 5.5 and 5.6; Claude Opus 4.5, 4.6, 4.7, 4.8, 5, 5.5 and 5.6; Claude Mythos 5.1 and 5.2; and Claude Fable 5, 5.1 and 5.2. Remember that Claude Opus 4.5 is deprecated on Anthropic-operated platforms, and partner-operated platforms choose their own retirement dates.

**Priya:** I need a Messages API call on Bedrock with Claude Sonnet 4.6 at low effort.

**Tomas:** Use bedrock-runtime. Claude Sonnet 4.6 is one of seven models listed there for Messages API effort but missing from the Amazon Bedrock Messages API list. The others are Claude Sonnet 5.6, Claude Opus 5.6, 4.6 and 4.5, Claude Fable 5.2 and Claude Mythos 5.2.